# How to add an OpenTelemetry destination in the Claude Console

A destination is the setting that tells the Claude API where to send OpenTelemetry spans and how to authenticate with the receiving observability platform. You need the admin role in your Claude Console organization to create one, because the developer role provides viewing access.

1. Open your organization's OpenTelemetry settings page at https://platform.claude.com/settings/opentelemetry and click **Add destination**.
2. Under **Provider**, pick your observability platform. For a listed platform, the Console asks for that platform's own details, such as an API key, in place of the **OTLP endpoint URL**, **Request headers**, and **Traces endpoint URL** fields. Pick **Custom** when your platform is missing from the list.
3. Give the destination a **Name** if you want one. The field is optional, and a label such as "Acme's observability platform" works.
4. In the **Traces** section, set **Span content** to **Metadata only** or **Full content**.
5. Set **Workspaces** to **All**, **Selected**, or **All except**. This decides which workspaces' spans reach the destination.
6. Click **Add destination** again to save. The destination's page opens.
7. Click **Send test**. The Console displays a message saying either that the destination received the test span or how the delivery failed.
8. Go to your observability platform and confirm that a span named `anthropic.test` is there.

Steps 7 and 8 are separate checks. The first reads the delivery result in the Console, and the second confirms arrival on the receiving side.